A small team keeps a JavaScript web service and a Python reporting script, and both build addresses from Zoom meeting identifiers. The lead wants the two to escape awkward characters in the same way.

The Zoom Plugin, a partner-built Claude plugin in Anthropic's knowledge-work-plugins repository, supplies matching helpers in its API Architecture reference. A meeting UUID, which identifies one meeting instance, must be double URL-encoded when it starts with `/` or contains `//`; any other UUID gets a single encode.

```javascript
function encodeUUID(uuid) {
  if (uuid.startsWith('/') || uuid.includes('//')) {
    return encodeURIComponent(encodeURIComponent(uuid));
  }
  return encodeURIComponent(uuid);
}
```

```python
from urllib.parse import quote

def encode_uuid(uuid_str):
    if uuid_str.startswith('/') or '//' in uuid_str:
        return quote(quote(uuid_str, safe=''), safe='')
    return quote(uuid_str, safe='')
```

In both languages, the result goes at the end of a Zoom REST API path such as `https://api.zoom.us/v2/past_meetings/`.